**We're on the Claude Team plan and already have Ping SSO planned, so SCIM comes with that, right?**

It doesn't. A Claude Team plan can use Ping Identity for single sign-on (SSO), but SCIM provisioning is available only on Enterprise plans and eligible Console organizations. That limit applies to both PingOne and PingFederate. On a Team plan, skip the SCIM step of the PingOne setup, going from the SAML configuration straight to assigning a population, and you can use JIT provisioning instead. The Claude Help Center article "Set up JIT or SCIM provisioning" covers both provisioning methods.